**`beta_rejected`: the session stopped asking**

Svetlana's gateway at a manufacturing firm validates requests strictly and refuses anything unfamiliar. In her test, Claude Desktop asked for the provider's safety review at first and then seemed to give up.

The diagnostic report shows a `not_requested` line with reason `beta_rejected`. An earlier request that asked for the Auto mode review got a `400`, `403`, `422`, `500`, or `502` from the gateway or the provider behind it, so the session stopped asking. Svetlana checks the gateway's logs to see which of the two refused. If her gateway did, it must accept both `dangerous-tool-use-2026-09-03` and `dangerous-tool-use-2026-10-15`, plus the `safeguards` field. If the provider did, she handles it like `server_unsupported`: use a provider and model that run the review, or, while Claude Code's built-in safety check hasn't ended, turn off **Server-side Auto mode checks** for now.